Tourists on a self-guided walking tour hear stories about each building, written by Claude Opus 5.6 and voiced by a speech synthesizer. Dramatic dots trip up the synthesizer, so the developer added a rule in capitals:

```text
NEVER use ellipses
```

A more effective instruction on the Claude API states the motivation behind the rule:

```text
Your response will be read aloud by a text-to-speech engine, so never use ellipses since the text-to-speech engine will not know how to pronounce them.
```

The first version names one forbidden mark and nothing else. The second tells Claude how the text will be used and why the rule matters, which is more information about the developer's goals. Current models, including Claude 4.6 and later and Claude Haiku 4.5, can generalize from such an explanation and deliver more targeted responses.